# Worked example: finding an access change with the Claude Platform Compliance API

This hypothetical example follows the behavior Anthropic described for the Claude Platform Compliance API in its March 30, 2026 announcement. The API exposes an activity feed, which logs security-relevant events across an organization.

**The sequence of events**

- In week one, an admin adds a member to a workspace.
- In week two, the organization contacts its Anthropic account team, and the Compliance API is enabled. An admin then creates an admin API key, the credential used to query the activity feed endpoint.
- In week three, a colleague updates account settings and creates another API key.

**Which category do these actions belong to?** Adding a workspace member, updating account settings and creating an API key are all admin and system activities. Anthropic defines that category as actions that modify access to or configuration of resources, and it lists modifying entity access as a further example.

**How does the admin find the week three changes?** Activity logs can be fetched with filters for time range, specific users, or API keys. The admin can query the feed for a time range covering week three, or filter by the colleague as a specific user.

**What about the week one change?** It will not appear. Adding a member to a workspace is a type of event the API tracks, but logging starts only when the API is enabled for the organization. Activities from before that moment are not available, and widening the time range back to week one does not recover them.